**Auto mode's built-in safety check: end-of-life warnings**

Auto mode's built-in safety check was announced as ending through a warning added in Claude Code 2.1.339 (December 7, 2026). The warning was shown in sessions that connect to Anthropic directly or through a gateway and don't get the server-side check that replaces the built-in one. A second warning in that release described what will change for hooks that edit tool input after the built-in check ends, for sessions that connect to Anthropic directly or through a gateway.